You can keep signing requests with SigV4 after leaving Amazon Bedrock for Claude Platform on AWS, provided the signer and the IAM permissions get new values. Look at the host you call today. `bedrock-runtime.{region}.amazonaws.com` goes with the name `bedrock`, and `bedrock-mantle.{region}.api.aws` goes with `bedrock-mantle`. In each case that name serves as the service name and as the IAM action namespace. Two STS actions are needed in addition, and the replacement for either old name is `aws-external-anthropic`.